Between meetings, the owner of a small translation agency wants to run one terminal command and see what her agent has been up to on a long catalog job. She has no wish to leave a window connected all afternoon. Polling suits this. For a Claude Managed Agents session, the Anthropic Python SDK fetches events with `client.beta.sessions.events.list`, given the session's ID. The returned object holds the events in its `.data` attribute, and each event has a `type` and an `id`.

```python
events = client.beta.sessions.events.list(session_id=session.id)
for event in events.data:
    print(f"{event.type}: {event.id}")
```

Each printed line pairs an event type, such as `agent.message` or `session.status_idle`, with that event's ID. Running the script again later gives a fresh look. The SDK call is preferred over hand-written `requests` or `httpx` polling, whose read timeouts don't cap a call's total duration.